**Q: When my MCP server answers `tools/list`, can I just send back a bare array of tools?**

A bare array doesn't match the schema. In the Model Context Protocol (MCP) 2026-07-28 schema, a server's successful response to `tools/list` is a `ListToolsResultResponse`, a JSON-RPC envelope with three fields:

```typescript
interface ListToolsResultResponse {
  jsonrpc: "2.0";
  id: RequestId;
  result: ListToolsResult;
}
```

`jsonrpc` is the string `"2.0"`, `id` is a `RequestId`, and `result` is an object of type `ListToolsResult`. Your array of tools belongs inside that result object, under its `tools` key. Keep the two similar names apart: `ListToolsResultResponse` is the whole message that the server sends, and `ListToolsResult` is only the value of its `result` field.